`schedule.cron.last_run_at` records the time at which a deployment's most recent scheduled run actually started. It is a read-only string in the `anthropic_beta_deployment` data source of the Anthropic Terraform provider. The value stays null until a scheduled run completes. Manual runs do not update it, and it is preserved after the deployment is archived.